Five kinds of content make up the documentation that one sample Claude Code slash command requests for a file: descriptions of functions and classes, parameter documentation, return value descriptions, usage examples, and edge cases and errors. The file is supplied by the user, hinted in frontmatter with `argument-hint: [source-file]`, and its contents are included through `@$1`, where `@` marks a file reference and `$1` is the first argument. The command-development skill of the plugin-dev plugin, in anthropics/claude-plugins-official, labels this sample the "Documentation Pattern".